Some Claude Haiku 4.5 workloads run without thinking or with a small thinking budget to keep token use down. When such a workload moves to Claude Haiku 5.5, the matching choice is a lower effort level: the model then does less thinking and may do none for simpler requests. The level is set in the Messages API request through `output_config.effort`, written in the form `"output_config": {"effort": "medium"}`, while `thinking` is omitted or set to `{"type": "adaptive"}`.